An engineer who plans a migration to Claude Opus 5.6 needs to know how long the older Opus model released on February 5, 2026 will remain usable. Work scheduled for any date before February 5, 2027 falls inside the committed period, because Anthropic will not retire that model earlier. The model covered by this commitment is Claude Opus 4.6, a legacy model that is still available.